Sitting on a server's disk at a veterinary clinic group is `data.csv`, an export of appointment no-shows. The developer wants a Claude agent to look for patterns in it, and the first attempt pasted rows into the message text, which became unwieldy.

With Claude Managed Agents (a beta API, reached through `client.beta()`), the file can be uploaded and later mounted in a session. In the Anthropic Java SDK the upload takes a `Path`:

```java
import com.anthropic.models.beta.files.FileUploadParams;
import java.nio.file.Path;

var file = client.beta().files().upload(FileUploadParams.builder()
    .file(Path.of("data.csv"))
    .build());
System.out.println("File ID: " + file.id());
```

`FileUploadParams` lives in the `com.anthropic.models.beta.files` package. The object that comes back carries the identifier `file.id()`, and that file ID is the value the clinic's code passes later when it mounts the export in a session.